**I attached our key an hour ago and its log shows nothing from Anthropic. Did it fail?** *The workspace was already busy, so I expected an entry for every API call.*

Neither observation points to a failure. With Enterprise Frontier Safeguards (EFS), in beta on Claude Platform, a customer-managed key's audit log shows calls from Anthropic once the key takes effect. On a workspace that already serves traffic, that can take up to a day after you save.

Even after that, the log won't mirror your traffic, because Anthropic's calls don't appear one per request. Use the log to see who calls the key. Any call from outside your team should come from the identity named on the setup page for your key's service, and another caller is a reason to contact your Anthropic account team.